To find out which identifier Slack itself uses for a connected workspace, a Terraform configuration reads the nested `slack` block. Slack's workspace identifiers start with `T`; `T0123ABCD` is an example. In the Anthropic Terraform provider, the data source `anthropic_beta_claude_tag_slack_workspace` returns this value as the String attribute `workspace_id` inside `slack`. Both the block and the attribute are read-only, so the configuration reads them and does not set them.

```text
slack.workspace_id    (String, read-only, starts with T)
```